A database column or validator sized around one observed string length is a fragile home for the encrypted value that comes with Claude's reasoning. The value is opaque, so its length isn't dependable and its contents aren't meant for parsing. It stays identical whichever `display` option a request picks. The Claude API reads it to check Claude's authorship of a thinking block and to bring back the full thinking later. This field is the block's `signature`.